The month-end-prep skill in Anthropic's Small Business plugin uses three numeric thresholds during a close: 0.50, 0.01 and 25. On the skill's Xero path, all three are expressed in the organisation's base currency. For an organisation whose base currency is AUD, they therefore mean AUD 0.50, AUD 0.01 and AUD 25. The base currency comes from the business context or, if it is missing there, from the Xero connector tool `get_organisation_info`.